Organizations serving minors through products built on Anthropic's API(s) should maintain a comprehensive suite of safety measures, which may include age verification, content moderation and filtering, monitoring and reporting, and educational resources. Technical measures supplied by Anthropic are not infallible, so they belong inside that suite and do not replace it. One such measure that organizations should implement, if Anthropic provides it, is a child-safety system prompt.